**Telling which step triggered a model run**

In a Claude API OpenTelemetry trace, a model run's parent span identifies what asked for it. A parent of `anthropic.compaction` means compaction made the request, while `anthropic.session.turn` means a Managed Agents turn did. A request span like `anthropic.messages.create` means the API request made it directly. On the Messages API, a tool span can also be the parent if that tool calls a model; the advisor tool is one such tool. The child span in every case is named `anthropic.model_request`.